**When do I need the `*.` wildcard? Some domain lists in Claude Managed Agents seem to want it and others don't.**

The wildcard matters for the environment's `allowed_hosts`, the list a cloud environment with `limited` networking applies to the web tools. An entry there matches one exact host unless it begins with `*.`. A web tool's own domain list is different: each entry already covers its subdomains.

Take the tool entry `docs.example.com` and three possible `allowed_hosts` values:

- `["example.com"]` does not cover it.
- `["docs.example.com"]` covers it.
- `["*.example.com"]` covers it.

With the first value, an enabled tool listing that entry in `allowed_domains` makes session creation fail with a 400 error. Managed Agents uses the beta header `managed-agents-2026-04-01`.